**Briefing: what maintainers of the Anthropic Ruby SDK expect from a pull request**

*Scope.* The CLAUDE.md file in anthropic-sdk-ruby asks that each PR carry one logical change and target the current default branch. Changes that only affect formatting go in a commit of their own.

*Commit messages.* The project uses Conventional Commits, and these drive both release-please and the changelog. The types in use include `feat(scope):`, `fix(scope):`, `chore` and `docs`, while `test` and `ci` are hidden.

*Decisions reserved for maintainers.* There are two to watch. A `!` or a `BREAKING CHANGE:` footer cuts a major version, which is rare, so a contributor explains the compatibility impact in the PR instead. New public surface, for example a `BaseTool` DSL keyword, a constructor option or an env-var name, is also a maintainer call and is not to be slipped into a fix.

*First review question.* It is usually "How do we already do this elsewhere?"

*Tests.* Any change in behaviour arrives with a test that fails before the change and passes after it, and it is worth saying so in the PR. When the code is shared with the beta API, the beta twin is covered too. Vacuous tests are a known hazard: most of a lookup table was once deleted while its "covering" test stayed green, because the inputs took a default path. In Ruby, `actual => expected` merely binds, and `assert_pattern { actual => ^expected }` is the form that compares.

*Description.* State what was wrong, what changed and what gives confidence: the failing-then-passing test, any manual verification and, for changes visible on the wire, what the sibling SDKs do. Call out behaviour changes and anything unverified, such as work done with no mock server or no cloud credentials.